**I want two scripts on my plugin's Stop event. I think each script needs its own matcher entry in hooks.json, correct?**

Not according to the advanced `enterprise-devops` example in the plugin-structure skill of Anthropic's plugin-dev plugin for Claude Code. There, a single matcher entry holds more than one hook, because `hooks` is an array. The `Stop` entry has the catch-all matcher `".*"` and lists two command hooks: `hooks/scripts/quality/check-config.sh` with `"timeout": 45` and `hooks/scripts/workflow/notify-team.sh` with `"timeout": 30`. Each hook keeps its own timeout value.

```json
"Stop": [
  {
    "matcher": ".*",
    "hooks": [
      {
        "type": "command",
        "command": "bash ${CLAUDE_PLUGIN_ROOT}/hooks/scripts/quality/check-config.sh",
        "timeout": 45
      },
      {
        "type": "command",
        "command": "bash ${CLAUDE_PLUGIN_ROOT}/hooks/scripts/workflow/notify-team.sh",
        "timeout": 30
      }
    ]
  }
]
```